A code-review agent rewrites an earlier part of its prompt mid-conversation whenever the repository's style guide changes, and some follow-up calls now fail with a 400 error. The cause can lie in the model. On Claude models with preserved thinking, a Messages API request that edits earlier content can get a 400 error when it sends thinking blocks back.

This condition matters for designs built on prompt caching with several `cache_control` breakpoints, where documents sit in their own segment so that they can be updated separately from tools and instructions. During a conversation on a model with preserved thinking, the agent should leave earlier content as it was and send the change, here the revised style guide, in a new message. Appending a turn without touching earlier content also lets all previously cached segments be reused.